**A morning with the Claude for commerce merchant agent**

The merchant agent in the open-source Claude for commerce blueprint supports the people who run a store. It has its own backend interface, through which it reaches analytics, catalog, inventory, pricing, and campaign systems. Five skills divide its work: performance insights, inventory and operations, catalog and listings, pricing and promotions, and marketing campaigns.

An operator starts with the daily digest, which lists what needs attention, including low stock, slow movers, and order exceptions. Sales look weak, so the operator asks why. The agent can explain why a metric moved, identify the segment that drove it, and report pace against a comparable period. An optional analysis delegate can run queries as well. Those queries are read-only and operate under a time and size budget.

Turning to a slow-moving product, the operator supplies a spec sheet, and the agent uses it to improve the listing and correct the catalog data. It recommends a promotion that stays within the store's guardrails and shows a margin preview. It also drafts a marketing campaign with audiences, placements, and a budget.

Nothing is live yet. The listing update, the promotion, and the campaign are each a staged change, identified by a server-generated ID and displayed as a preview card. Price changes and inventory actions are handled the same way. Guardrails such as maximum price move, promotion depth, restock size, campaign budget, and protected fields are checked once at staging and a second time when the change is applied.